Async tools on the Claude Messages API remove a bottleneck in tool use. The feature lets an application answer a slow call at once and send the real result later. While that tool is still running, Claude can do three things: call the application's other tools, tell the user what is happening, and respond to the user's next message. An application that doesn't use the feature leaves Claude without any of the turn's tool results until the slowest call has returned.